`computer_20251124` works on Amazon Bedrock with Claude Sonnet 5.5 and Claude Haiku 5.5, but not with Claude Sonnet 5.6, which answers it with a 400 error as it does every earlier computer use tool version. Bedrock code that moves from either of those two models to Claude Sonnet 5.6 therefore has to adopt the `computer_toolset_20260801` toolset, drop the old tool's beta header, and update its request and agent loop.